After a bad deploy, an insurance company's prompt-screening service spent a while returning errors. Then its incoming traffic dropped to almost nothing, although employees were still at work. The on-call engineer suspects a firewall change.

A likelier explanation is the circuit breaker in Inference hooks, the Claude Enterprise-only feature that sends governed requests to an organization's AI security server for an allow or deny verdict. Webhook failures are outcomes such as timeouts, non-200 statuses, and unreachable endpoints. When they are sustained and attributable to the server, the breaker trips and enforcement stops. Anthropic ceases contacting the server for verdicts.

During that period the organization's failure handling setting governs every request, so requests are blocked or proceed without inspection according to that setting. The engineer should check which behavior is configured and fix the deploy. An `inference_hooks_circuit_breaker_tripped` activity in the Activity Feed confirms the trip.